**We've shipped a few Zoom integrations, and I've been treating the passcode variable as mandatory in our Unreal build. It's always required, isn't it?**

No. The Unreal Meeting SDK reference in the partner-built Zoom plugin for Claude, found in the anthropics/knowledge-work-plugins repository, marks `ZOOM_MEETING_PASSWORD` as "Conditional" instead of required. The variable holds the meeting passcode, and you get its value from the Zoom invite details or from the Meetings API.

For comparison, the variables which that reference marks "Yes" under Required are `ZOOM_SDK_KEY`, `ZOOM_SDK_SECRET` and `ZOOM_ROLE`. `ZOOM_MEETING_NUMBER`, the meeting identifier, is needed to join or start a meeting.